"Basic iframe Embedding" is an example in the Web SDK Embedding guide of the Zoom plugin for Claude. It places an iframe in the parent page with five `allow` entries and four `sandbox` entries, and styles it at 100% width, 600px height and no border.

```html
<!-- Parent page -->
<iframe
  id="zoom-frame"
  src="https://your-app.com/meeting-page"
  allow="camera; microphone; display-capture; autoplay; clipboard-write"
  sandbox="allow-scripts allow-same-origin allow-forms allow-popups"
  style="width: 100%; height: 600px; border: none;"
></iframe>
```